Contract review, citation accuracy, and long-document comprehension are the three things Anthropic says Claude is tested on for legal use. Alongside that list comes the company's claim that the models meet high legal benchmarks, made about Claude's models as a group and not about one particular version. Both points appear on the Claude for legal teams page, in the entry titled "Models built for legal reasoning".